**Q: My system prompt tells the agent to save finished reports in `/srv/reports`, but my self-hosted Managed Agents worker uses `/workspace` as its working directory. How do I let the `write` tool go there?**

With an SDK worker, add `/srv/reports` to the `allowed_roots` option of `AgentToolContext` (TypeScript: `allowedRoots`; Go: `AllowedRoots`). `AgentToolContext` is the execution context for tool calls, and this option lists directories that the file tools can reach in addition to the working directory. It covers all five file tools: `read`, `write`, `edit`, `glob` and `grep`. The alternative is a directory inside the working directory, such as `/workspace/outputs`.

Treat the list as a guardrail for those file tools and not as a sandbox, since `bash` is not constrained by it. Managed Agents is in beta.